**`!mute` in Claude Tag**

`!mute` stops Claude from replying in a thread it is part of. Run it inside that thread:

```text
@Claude !mute
```

Muting in Claude Tag is per thread by design. Other threads, the channel's top level, routine posts, and service notices are unaffected. To mute a thread, or to unmute it with `@Claude !unmute`, you need the same access that you'd need to message Claude there.